**Mailbox approval, software versions, and content blockers in Claude for Outlook**

Unapproved mailbox access is the cause to suspect in Claude for Outlook when the only failures are features that look beyond the open email, such as triage, search, and free/busy lookups. Three other causes apply when Claude also cannot read attachments on the open email or change an open draft: Chrome or Microsoft Edge at version 137 or earlier in Outlook on the web, a Microsoft Edge WebView2 Runtime at version 137 or earlier in Outlook on Windows, or a content blocker.